Before installing anything, Tomasz, a game studio's build engineer, likes to know exactly when an add-on will step into his work. Looking at a governance add-on for Claude Code, he asked at which moments it runs on its own, apart from anything he requests.

The Sosa Governor plugin answers this in its Claude marketplace listing, which names three hooks. A hook is a step tied to a particular moment in a session. SessionStart runs when a session starts. PreToolUse runs before a tool call. PostToolUse runs after a tool call.

So in a typical session, Tomasz can expect one hook at the very beginning, then one ahead of a tool call and another once that call is done. These three hooks ship alongside the plugin's sosa-governor skill, which handles on-demand audits, compliance checks, and reporting.